Closing or triaging an in-scope SEP (a Model Context Protocol proposal) about MCP Apps does not require group consensus, though the rationale has to be documented. Scheduling meetings, handling their logistics, and prioritizing proposals inside the group are likewise autonomous decisions. The authority for all of these belongs to the WG Leads of the MCP Apps Working Group. Admitting a new WG Member is assigned to WG Member sponsors instead.